**Forced `tool_choice` in the Claude API**

The `tool_choice` parameter can force Claude to use one particular tool. The request sets `type` to `tool` and supplies the tool's name:

```python
tool_choice={"type": "tool", "name": "print_sentiment_scores"}
```

This form suits work in which one tool should always run, such as scoring the sentiment of every tweet. Support depends on the model. Claude Haiku 5.5 accepts forced `tool_choice`, while Claude Opus 5.5, Claude Sonnet 5.5 and Claude Fable 5.1 reject it with a 400. On those three, use `{"type": "auto"}` with an explicit instruction naming the tool, add `"strict": true` to the tool definition, or use structured outputs (`output_config.format`).